**Q: I'm writing a parser for the response from the Claude API's list-federation-rules call. Is the top level a bare array of rules?**

It's an object, not an array. `GET /v1/organizations/federation_rules` returns two top-level fields. `data` is an array of FederationRule objects, and `next_page` is either a string or null.

Iterate over `data` to read the rules themselves. Type `next_page` as nullable in your parser: a string value is an opaque cursor that you send as the `page` query parameter to get the next batch, while null means you've reached the end of the results.